The Claude Console's Rate limits page (`platform.claude.com/spending/rate-limits`) reports an organization's usage tier and current limits. Two platforms are exceptions for the tier shown: on Claude Platform on AWS and on Claude Models on Google Cloud (Anthropic managed), it reads **Custom tier** for every organization, whatever the usage tier. The Start, Build and Scale monthly spend caps still apply there, with platform-specific differences such as how spend is counted and how the cap is raised.